**Decision guide: does Anthropic's government IT modernization webinar fit your needs?**

Anthropic offers an on-demand webinar titled "Best Practices for Government: IT Modernization with Claude." Claude is Anthropic's AI model. Three checks help a prospective viewer decide whether to watch.

**1. Check your role.** If you are a chief information officer (CIO) or you lead IT modernization at a public sector organization in the United States, you belong to the audience that Anthropic names for this webinar.

**2. Check your question against the stated topics.**

| What you want to know | Matching topic |
|---|---|
| How do we begin? | Where to start |
| How do our own people stay in charge? | How to keep your team in control |
| How do we handle security along the way? | How to modernize securely |
| What has Claude added for organizations like ours? | What's new from Claude for the public sector |

**3. Check whose experience you want to hear.** If you are looking for a first-hand account from inside government, the featured speakers include Chris Tonjes, who is Chief Information Officer at the DC Department of Employment Services. The webinar presents a government technology leader's experience of modernizing a legacy system (an older system still in use) with Claude, along with what was learned and how peers can take on such work securely. If you also want to hear from Anthropic, two of its public sector staff are featured as well: Chesley Chan from technical staff and Michael Caracciolo from marketing.